**Q: We tuned effort levels and prompts carefully for Claude Fable 5 last time. The default is still `high`, so surely those results transfer to Claude Fable 5.2?**

Don't assume that they do. Claude Fable 5.2 defaults to `high` effort, but moving from `claude-fable-5` to `claude-fable-5-2` still calls for three follow-up tasks:

1. Repeat your effort sweep, comparing effort levels on your own evals. Claude Fable 5.2 supports all five levels.
2. Establish new baselines for cost and latency. Prices have changed: $8 USD input and $40 USD output per million tokens, versus $10 USD and $50 USD on Claude Fable 5.
3. Review the system prompts, skills and other instructions that you carry over, because they were designed for earlier models.